`prefix_mismatch_behavior`, when left unset, had a strict consequence on Claude Fable 5.2 and Claude Mythos 5.2 at their November 9, 2026 launch: any request that failed the prefix check received a 400 error, and this held on every account. The release notes counted it among the changes from Claude Fable 5.1 that could break code, and advised checking before the switch whether the code changes `system`, `tools`, or earlier messages.